**Three code paths to audit before switching to Claude API version `2026-10-21`**

An integration might count tokens before sending a prompt, call Claude directly for live traffic, and submit batches for bulk work. All three paths need review when moving from `2023-06-01` to `2026-10-21`, because the Messages API breaking changes cover direct requests to `POST /v1/messages`, token counting calls, and each request in a Message Batch created under the new version. Fixing only the live request builder leaves the token counter and the batch builder exposed to the same rules.